"Learning goal" is the second part of an English language arts plan from Anthropic's `k12-lesson-plan-creation` skill, and it has three elements. The Big Idea is an enduring understanding written in one sentence and tied to the text and unit. The SWBAT ("students will be able to") bullets are drawn from learning components in the Learning Commons Knowledge Graph and name specific sub-skills. The Prerequisite gives the prior standard by code + gist, plus one sentence on the prior knowledge assumed.